**Q: I figured the onboarding in Anthropic's Small Business plugin starts by recommending some accounting software. Is that how it goes?**

No. The happy-path pass criteria for smb-onboard, the plugin's onboarding skill, rule that out. They require Claude to ask about the owner's biggest day-to-day headaches before naming any tool category. Only then does Claude name a category, such as bookkeeping, and ask what the owner uses. Claude is never to propose a vendor.

In the skill's example transcript, Claude first asks: "What are your biggest day-to-day headaches — money stuff, keeping up with customers, scheduling, or something else?" The made-up owner, Maria, answers cash flow. Claude replies, "Let's start with your bookkeeping — what do you use?" and it is Maria who names Xero.